**Q: Can we use Claude Fable 5 in Claude Code under our BAA? We also have zero data retention for Claude Code.**

Not while your organization has zero data retention (ZDR) for Claude Code, unless Anthropic has expressly authorized it for your organization. Claude Fable 5 is one of the Covered Models, the models that need 30-day data retention.

Apart from that exception, Covered Models are available and covered under the Business Associate Agreement (BAA) in Claude Code (local mode) and Cowork (local mode) once the HIPAA configuration is applied to a Claude Enterprise organization. That configuration is the organization setting that brings both products under the BAA, and local mode means the terminal, the Code tab of Claude Desktop, or Cowork in Claude Desktop, running on a member's own computer.